The finance lead at a consultancy notices that long conversations in the desktop app cost far more than planned, and that replies feel slow. The engineer who owns the company proxy admits that it drops unfamiliar fields and stamps the current time into every system prompt.

Both habits break prompt caching. Claude Desktop on 3P (third-party) sessions send `cache_control` breakpoints with each turn, and the LLM gateway (here, that proxy) must forward these fields or translate them for the upstream provider. When a gateway strips `cache_control`, or changes the system prompt or tool list from one request to the next, the provider reprocesses the whole conversation on every turn at full input-token cost and with higher latency. The engineer should let `cache_control` through, or translate it, and stop altering the system prompt and tool list between requests.